Two authors of Model Context Protocol (MCP) proposals leave the same meeting cycle without a decision, and both wonder whether they lost their place in line. Keiko's proposal was sent back for substantive revision. Rafael's was ready, but the agenda simply had no room for it.

MCP's SEP-3398, accepted on 2026-10-14, answers through the readiness date, a field on each entry in the SEP review queue. Release managers order proposals within a review category by roadmap alignment first and then by that date, oldest first. Keiko's proposal receives a new readiness date when it is resubmitted, so its old date no longer helps it. Rafael's proposal keeps its original date, because lack of agenda time was the sole reason for deferring a ready proposal. Neither author is promised a slot, since queue placement does not guarantee review time.